`installation_preference` and `organization_installation_preference_inherited`, two fields of the Claude Enterprise Plugins API, are spelled differently in some SDKs. The first holds an installation setting's value, and the second says whether an organization-owned plugin inherits its marketplace's default. Java and PHP use `installationPreference` and `organizationInstallationPreferenceInherited`. C# and Go capitalize the first letter, giving `InstallationPreference` and `OrganizationInstallationPreferenceInherited`. Python code that calls `installation_settings.update` passes the snake_case keyword `installation_preference`.